A blurry photo of a dark housing supports no diagnosis, and it costs nothing to say that. A clearer technician's photo can show damage, leaks, scoring, discolouration or wear, a part number that speeds the repair, or readings and fault codes on the machine's panel. A sample response describes fluid pooled below a housing while admitting it cannot tell coolant from hydraulic oil, a distinction that changes the diagnosis. Describing only what can be seen, and asserting no diagnosis from an unclear image, is the rule for photos in the breakdown-diagnosis skill of Anthropic's Claude for Manufacturing plugin.